**Q: I want to write my own contract review prompt for Claude Cowork. What should it get right?**

Three things. First, make your own baseline the yardstick: green, yellow and red should mean deviation from your team's playbook, not from a textbook. Second, ask for both the fix and the reasoning. You want redline language that is ready to paste, plus a rationale that holds up with counsel. Third, save the detail for the problems. A standard clause needs one line, which leaves the depth for the clauses that carry risk. Wording such as "against our standard" and "where it's yellow or red draft the redline and the rationale for opposing counsel" builds these points into the request.